In the output of `/claude-api cost-optimize`, the Claude API cost-optimization workflow, the cost profile and plan holds four things. It states the assumptions made at the start: scope, quality bar and baseline. It gives the token profile. It names each chosen lever (a technique for lowering spend, such as prompt caching) together with the measured expectation that the lever carries. Finally, it lists the levers deliberately skipped, with reasons, counting any that were dropped for platform availability.